**Which Claude models give the steepest discount on cached reads?**

Claude Fable 5.2, Mythos 5.2, Fable 5.1 and Mythos 5.1. With prompt caching, a cache read (a later request retrieving stored content) is priced as a multiple of the model's base input price, and these four have the lowest multiplier, 0.025x. That comes to $0.20 per million tokens on Fable 5.2 and Mythos 5.2, and $0.25 per million tokens on Fable 5.1 and Mythos 5.1. The Mythos models are limited to organizations verified through Anthropic's verification programs.

Don't carry these numbers over to other models. The multiplier ranges from 0.025x to 0.1x across Claude models, so no single cache read price holds for all of them.